`directoryConnectorID` and `connectorID` are two differently named string arguments in the beta organization methods of the Anthropic Go SDK. `directoryConnectorID` fills the path parameter `directory_connector_id` and addresses single items in `client.Beta.Organization.ConnectorRequests` and `client.Beta.Organization.ConnectorRequestBlocks`. `connectorID` fills `connector_id` and is taken by `client.Beta.Organization.Connectors.Get` and `Connectors.RBACRoles.List`. The two signatures show the difference:

```go
client.Beta.Organization.ConnectorRequests.Get(ctx context.Context, directoryConnectorID string, params anthropic.BetaOrganizationConnectorRequestGetParams) (*anthropic.BetaConnectorRequest, error)
client.Beta.Organization.Connectors.Get(ctx context.Context, connectorID string, params anthropic.BetaOrganizationConnectorGetParams) (*anthropic.BetaConnector, error)
```